The `/privacy-legal:customize` skill in Anthropic's claude-for-legal repository carries a guardrail titled "Flag internal inconsistency." When a requested change would make the user's privacy practice profile inconsistent, Claude is told to flag the tension. The skill offers two examples: a "processor only" orientation while controller playbook positions are active, and "no EU nexus" while standard contractual clauses (SCCs) remain in the default template.